**batch-edit-recordings (Descript plugin for Claude)**

`batch-edit-recordings`, included in the Descript plugin for Claude, runs one edit across many recordings. The Claude marketplace listing gives two examples: cleaning up every episode in a folder, and making vertical versions of a series. It works in stages, testing the edit on the first recording, then running the rest and reporting links.